**How to run the interview and draft the profile in smb-onboard**

These steps are the ones that the smb-onboard skill in Anthropic's Small Business plugin gives Claude for learning about an owner's business.

1. Cover five topics: what kind of business the owner runs, how many employees it has, the top headaches, the tools in use, and how often the owner wants check-ins.
2. Ask one question at a time, and receive the full answer before moving on. The skill reasons that five questions presented together feel like a form and lead owners to skim-answer or drop off, whereas conversational pacing produces richer answers and higher completion.
3. If the owner signals that they are in a hurry, compress the interview to industry, headaches and tools. The shortened interview keeps all three, because the skill says never to skip them.
4. Show the draft business profile, wait for approval, and then write it.

The sample profile in the skill's gotchas.md file uses example data for a hardware store:

```
Business: Lakewood Hardware — retail hardware store
Size: 4 people (including owner)
Top headaches: cash flow gaps · slow-paying contractors · scheduling part-timers
Connected tools: QuickBooks, Gmail
Country: US
Currency: USD
Financial year end: 31 December
Weekly cadence: weekly check-in every Monday
Onboarded: 2026-04-23
```

The fields are Business, Size, Top headaches, Connected tools, Country, Currency, Financial year end, Weekly cadence and Onboarded, the last of which records a date. In the example, Claude introduces the block with "Here's what I'm about to save as your business profile — let me know if anything needs fixing:" and follows it with "Look right? I'll save it once you confirm."